Replacing the entire history with the returned summary is what the regular compaction loop does. If the conversation continued during summarization, that would discard the newest turns. With the Claude Python SDK, the fix is to overwrite only the front of the list, up to `sent`, the message count recorded when the request went out:

```python
if summary.stop_reason == "compaction":
    history[:sent] = [{"role": "assistant", "content": summary.content}]
```

`summary` is the compaction response, and any other `stop_reason` leaves `history` alone. This partial replacement is the swap used in background compaction, a beta feature of the Claude API.